Two Chart.js sizing options are shared across chart types in dashboards made with Anthropic's `/build-dashboard` skill: responsiveness is switched on and aspect-ratio maintenance is switched off. The settings appear as `responsive: true` and `maintainAspectRatio: false`. Anyone reading the skill's code in the data plugin of the knowledge-work-plugins repository will find this pair in both the line chart function, `createLineChart`, and the bar chart function, `createBarChart`.

```javascript
responsive: true,
maintainAspectRatio: false,
```